The head of a game studio's engineering division administers her team's Claude organization. When corporate IT says it will run logins for the whole company from one place, she asks whether she will lose her member list and the settings her team has chosen.

Those stay with her organization. Under Claude's centralized management, announced by Anthropic in beta on November 5, 2026, each organization keeps its own members, roles, settings and organization-level security controls.

What changes is a specific set of items. Single sign-on, directory sync (SCIM), domain verification and groups are managed once, in the admin console at admin.claude.com, instead of in each organization. That console belongs to the parent organization, which represents the company across its Claude Enterprise and Claude Platform organizations.